# Decision guide: recovering from a Thread error in the Claude Messages API

In the Claude Messages API, a Thread is a conversation whose state is stored between turns. A request continues a Thread by naming an earlier response in `previous_message_id`. Replaying means sending the full conversation with this setting:

```
thread: {"type": "create"}
```

Choose the recovery by the error code.

**Is it `thread_already_continued` (HTTP 400)?** The named response has been continued before, and a response can be continued only once. Use the `id` of the Thread's most recent response instead.

**Is it `thread_continue_in_flight` (HTTP 400)?** Another request is still continuing from that same `previous_message_id`. Either wait until it completes and continue from its response `id`, or replay.

**Is it `thread_fingerprint_mismatch` (HTTP 400)?** Some fields must stay the same across a Thread's turns, and at least one differs from the value stored with the Thread. The message names every such field. Send the stored values, or replay in order to change them.

**Is it `thread_unsupported_request` (HTTP 400)?** The request pairs `thread` with a request field or an organization setting that Threads do not support. When `unsupported` is present, it names the cause. Change that field, or send the full conversation without `thread`.

**Is it `thread_not_found` (HTTP 404)?** No usable Thread state exists for the `previous_message_id`. Replay, which starts a new Thread.

Replaying is therefore a listed remedy for three of the five codes: the in-flight, fingerprint and not-found errors.